**`tooling_in_unit_price`**

`tooling_in_unit_price` is a supplier-bid field in Anthropic's claude-for-manufacturing plugin that records whether tooling is included in the unit price. The supplier-bid contract says that a bid with this field true is shown in the `supplier-quote-request` comparison and flagged. The reason given is that its piece price is not comparable to a bid with tooling separate.

```yaml
tooling_in_unit_price: true
```